A chat application that saves its history should store Claude's web search turns whole. Suppose it trims each search result to a title and link before writing it to a database, then replays that history on the next Messages API call. The request is rejected with a 400 validation error, because data that the API decrypts to rebuild the search results in Claude's context is gone. An edited copy fails the same way. Resend the assistant's content blocks unchanged, including each result's `encrypted_content`.